The `search` skill in Anthropic's enterprise-search plugin recognizes five explicit filters that a user can put in a query. `from:` filters by sender or author, and `in:` filters by channel, folder or location. `after:` keeps only results after a date, while `before:` keeps only results before a date. `type:` filters by content type, with the types given as message, email, doc, thread and file.